**Questions and Answers About AI Fluency for Scientists (beta)**

**What is it, and how long does it take?**
It is a beta course on Claude Academy that teaches working scientists to approach their work in an AI-fluent way. Its 40 lessons add up to about 3 hours.

**Can it be done in short sittings?**
Each lesson lasts from 2 to 7 minutes. Most of them are hands-on exercises in Claude.

**Is there a badge for finishing?**
No. The course offers no completion badge.

**Why does it go beyond chatting with an AI?**
Chat requires you to direct each step yourself, so the time savings stop when you leave. The course's lessons on working agentically deal with handing over an entire workflow and knowing whether to trust what comes back.

**What do those agentic lessons produce?**
You finish them with two things. One is a tested skill that performs part of your work the way you would. The other is an agent that gives you a report on your field each week.

**Why build a personal benchmark when models already have published scores?**
The course gives two reasons: new models are released often, and their public scores reveal little about your particular work. A benchmark of your own is a repeatable way to measure progress on the tasks you care about.

**How quickly does the benchmark give an answer?**
When a new model comes out, the benchmark lets you tell in minutes whether that model is better at your work.